A developer for a travel publisher has code that joins the first half of a long city guide to whatever the follow-up request returns. After switching to the API's built-in continuation, he notices that the opening chapters appear twice in the saved file.

The cause is how Resumable Messages, a Claude API beta using the `resumption-2026-10-08` header, returns an interrupted block. When a request resumes the turn with its resumption token, the block arrives whole: it contains the output from before the pause as well as the new output. Prepending the earlier partial text duplicates it, so he should keep the returned block as it is.

A `stop_reason` of `end_turn` tells him that the turn is finished. In a two-request case, the finished assistant turn might consist of the `thinking` block from response 1 and the `text` block from response 2.